**Rewriting had to come before comparing**

Switching to a different current Claude model would not have rescued one measured migration's requests, because probes showed that all current models refused the same field. The comparison between models was stalled until that part of the request was written anew. The offending setting had been planted as legacy material: a thinking configuration in a dated budget-tokens shape.